The October 21, 2026 versions of the Claude client SDKs (Python, TypeScript, C#, Go, Java, PHP, Ruby) and the `ant` CLI changed three things for anyone upgrading. First, they sent API version `2026-10-21` by default. Second, they contained breaking changes that did not depend on the API version. Third, they were licensed under Apache 2.0 instead of the MIT License.